Amara mounted her monorepo in a Claude Managed Agents session, and the agent knew nothing about the deployment instructions she had written. She had saved them inside a service folder, at `services/billing/.claude/skills/deploy/SKILL.md`.

The location is the cause. Claude Managed Agents (beta `managed-agents-2026-04-01`) discovers repository skills from one place only: `.claude/skills/` at the repository root. Each skill gets its own directory, with a `SKILL.md` at the top level of that directory. Claude Code uses the same convention. Amara moves the skill so that its path from the root is:

```
.claude/skills/deploy/SKILL.md
```

The scan happens at session start, so she creates a new session on the updated branch. Discovery also requires an Anthropic-hosted `anthropic_cloud` environment, as self-hosted sandboxes don't clone GitHub repositories.